Enterprise Frontier Safeguards (EFS) comes with requirements for any business that offers it to its own customers, who are called end customers. These rules cover which end customers may be served, how many user profiles are needed, and which organization carries the traffic. Most of them turn on whether an offering is classified as promptable or non-promptable. Zero data retention (ZDR) follows a different path: a business offering ZDR begins by checking which end customers are eligible.